After a project moves from standalone Claude Design to Claude, its owner may want fewer people to reach the read-only copy left behind. On Team and Enterprise plans, that owner can take people off, drop their access level, or switch off the link, although design systems don't offer this. New people are added by sharing the artifact in Claude. The control for narrowing access in the standalone copy is "Share."